An application using tools with the Claude Messages API needs to detect when a tool has been called, which one, and with what arguments. Those details arrive in the assistant's content array: the tool's `name`, its arguments in `input`, and a call identifier in `id`. A sentence like "Let me check the weather." may occupy an earlier `text` block, so the call is not always the first element. The block to look for has the type `tool_use`:

```json
{"type": "tool_use", "id": "toolu_abc123", "name": "get_weather", "input": {"location": "Paris"}}
```